Working with one specific service account in a Claude API workspace means putting both IDs in the path `/v1/organizations/workspaces/{workspace_id}/service_accounts/{service_account_id}` and authenticating with an OAuth access token scoped `org:admin`, since Admin API keys are refused there. Removing that member is a `DELETE`, the Delete Service Account Workspace Member endpoint. Modifying it is a `POST`, Update Service Account Workspace Member, and reading it is a `GET`, Get Service Account Workspace Member.